**`claude-opus-5-6` and Sonnet 5.6 on the Claude apps gateway**

Opus 5.6 (`claude-opus-5-6`) and Sonnet 5.6 need explicit setup on a Claude apps gateway, even when `auto_include_builtin_models` is on:

1. Run Claude Code v2.1.354 or later on the gateway server.
2. In `gateway.yaml`, list the model's built-in ID in `models`, ahead of older Opus or Sonnet entries.
3. Add it to any upstream's own list or policy `availableModels` list that excludes it.

```yaml
models:
  - id: claude-opus-5-6
    upstream_model:
      bedrock: us.anthropic.claude-opus-5-6
  - id: claude-opus-4-8
    upstream_model:
      bedrock: us.anthropic.claude-opus-4-8
```

Requests for an unlisted model return a 400 error saying it `is not in the operator's model allowlist`.